The customer-held path of Enterprise Frontier Safeguards (EFS) for customer traffic (beta) runs in a fixed order. The company serving Claude first onboards the customer up to the point where Anthropic approves. Only then does it set up that customer's own bucket, where safety data is stored, and key. Eligibility is required of this customer no matter what kind of product is involved, so a non-promptable offering, one without open-ended prompts and open-ended output for end users, gives no exemption.